# How to Opt a Website Out of ClaudeBot

ClaudeBot is the Anthropic robot that collects web content which could potentially be used in training Anthropic's generative AI models, to enhance their utility and safety. Restricting it tells Anthropic that the site's future materials should be excluded from its AI model training datasets. These steps block it from a whole site.

**1. Open robots.txt.** This file sits in the top-level directory of the site and carries directives for crawlers. Anthropic's bots treat its industry standard directives as "do not crawl" signals and honor them.

**2. Add the rule.** The first line names the bot, and the second line closes the entire website to it:

```
User-agent: ClaudeBot
Disallow: /
```

**3. Repeat for each subdomain.** The rule has to be added for every subdomain that should be opted out. An owner who runs `www.example.com` and `blog.example.com` and wants both excluded edits the robots.txt file of each.

**4. Keep the file readable to Anthropic.** Modifying robots.txt is the required way to opt out. Other methods, such as blocking the IP addresses that Anthropic's bots operate from, may not work correctly and may not persistently guarantee an opt-out. The reason is that an IP block gets in the way of Anthropic reading the robots.txt file, which is where the opt-out is declared.

The rule shown names ClaudeBot. Anthropic's two other robots, Claude-User and Claude-SearchBot, serve different purposes, and a site owner sets preferences for those separately.